A final result is the `tool_result` block that ends a tool call in async tools, a stable Claude Messages API feature for slow custom tools on select models such as Claude Mythos 5.2. It is defined by exclusion: every `tool_result` block counts as final unless it has `status: "running"`. The block that does have that value is called a running result, and it is the only kind that leaves the call open.